When a WPF app built on the Zoom Video SDK raises a video event, the event has to deliver an image in WPF's own type along with a user identifier. The Zoom plugin's Windows UI Integration Guide, in Anthropic's knowledge-work-plugins GitHub repository, does this with a `BitmapSource Frame` property, replacing the Bitmap, and a `string UserId` property:

```csharp
public BitmapSource Frame { get; set; }  // WPF type
public string UserId { get; set; }
```

The class holding both is `VideoFrameEventArgs`, a subclass of `EventArgs`.